The reason string `auto-disabled after sustained delivery failures` appears on a Claude Managed Agents (beta) webhook endpoint whose deliveries failed continuously for a sustained period. What triggers it is the length of the uninterrupted failure, and the number of failed deliveries isn't the measure. Any single `2xx` response from the endpoint resets the window. For that reason, one event that fails intermittently isn't able to get the endpoint disabled. After repairing the receiver, you can re-enable the endpoint in the Claude Console.